Three identical-looking errors appear in a translation agency's logs every time a project manager sends a message. The agent still replies, but it no longer consults the glossary, the translation memory or the job tracker. All three services are healthy.

The pattern matches an organization-level change. The agent runs on Claude Managed Agents (beta) and reaches those services as MCP (Model Context Protocol) servers. When an admin turns off the MCP connector in the Claude Console, sessions that already exist keep running without their MCP tools. At the start of every turn, such a session emits one `mcp_connection_failed_error` per MCP server, so three servers yield three errors per turn.

An unreachable server raises the same error type, which makes the two causes easy to confuse. The developer should ask an admin about the setting. It is not available on Amazon Bedrock.